**Our tenant is GCC High and I can't find Integrated apps in the Microsoft 365 admin center. Where do I deploy the Claude add-in for Excel, Word, and PowerPoint?**

Use **Settings > Add-ins**. Microsoft doesn't offer its **Integrated apps** page in its government clouds, so GCC, GCC High, and DoD tenants deploy Claude for Microsoft 365 for Claude for Government from the Add-ins page, which is Microsoft's Centralized Deployment. There you upload the add-in's manifest, a small XML file that tells Office where to load the add-in from, and assign it to users. Claude for Microsoft 365 is in early access in Claude for Government, so your agency requests access through its Anthropic representative.